**If I close the domain dialog while DNS is still propagating, will the Console hand me a different TXT value next time? I don't want to edit our zone twice for this Linked billing app.**

You'll get the same record until it expires, which is 30 days after the Claude Console first displayed it. A domain that still reads **Not proven** after you've added the record means the DNS change hasn't taken effect, and that can take up to 48 hours. Closing the dialog box and returning later is the intended path. If you were publishing the app, start publishing again. If you were changing a live app, repeat the same edit. Linked billing is part of Claude Platform OAuth, which is a beta service.